**My API key works fine in Claude Code, so why does `claude --cloud` say `Unable to get organization UUID`?**

An API key isn't enough for this command. Both `claude --cloud` (which starts a cloud session) and `claude --teleport` require sign-in with a claude.ai account. With an API key, a Console sign-in, or stale stored account details, you see `Unable to get organization UUID` or a message beginning `Cloud sessions need a claude.ai sign-in.`

Sign in from your shell with your claude.ai account, then retry the command:

```bash
claude auth login
```

Inside a running session, `/login` does the same thing. An error that names your provider instead points to a different cause, namely that Claude Code is configured for a third-party provider.